C2SP tlog-tiles, C2SP signed note, RFC 9162, and RFC 8785 are the four public specifications underlying Anthropic's Access Transparency transparency log, a beta feature read through the Compliance API. Their roles are divided as follows:

- **C2SP tlog-tiles** and **C2SP signed note** give the wire formats for tiles, entry bundles, and checkpoints.
- **RFC 9162** gives the Merkle tree, inclusion proof, and consistency proof algorithms.
- **RFC 8785**, the JSON Canonicalization Scheme, is used for leaves, the log entries made from individual events.

Endpoints and response shapes can change during the beta.